Because Zoom retries webhooks, a server may receive the same event more than once and needs a way to avoid duplicate processing. One approach logs the repeat, skips the handler and replies 200 anyway. Repeats are recognized by an ID of the form `${event}-${event_ts}-${payload.object?.id || ''}`, which is added to an in-memory `Set` the first time it is seen. The Zoom plugin's `webhook-server.md` in anthropics/knowledge-work-plugins names that ID `eventId` and the Set `processedEvents`.

```javascript
  // Mark as processed
  processedEvents.add(eventId);

  // Handle event
  handleEvent(event, payload);

  res.status(200).send();
```